**Two programs, the same answer, one endpoint**

"Not eligible" is the status under zero data retention (ZDR), and "Not eligible" is the status again under HIPAA, for the Claude Platform feature that lets Claude call Model Context Protocol (MCP) servers on a private network. That feature is MCP tunnels, currently a research preview. ZDR and HIPAA are the only data handling programs listed for it, so it sits outside every one of them. The path that the two statuses attach to is `/v1/tunnels`.